Biomarkers, imaging results, body composition data, a doctor summary and trends over time are all kinds of health information that a user can bring into a conversation with Claude, provided they belong to that user's published Elfcare results. Asking about them takes a connected account and consent to read-only access. The plugin that covers this material is Elfcare, listed in the Claude marketplace.